**Does the code survive a failed exchange?**

A failed exchange can still spend the single-use authorization code in the Claude Platform OAuth beta. That happens when the `redirect_uri` or the PKCE `code_verifier` you sent doesn't match the code, which is reported as `invalid_grant`. It also happens when the `billing:attribution` scope has been taken off your app, reported as `invalid_scope`. A refusal because the app isn't set up for the request costs neither the code nor a refresh token; that refusal is `unauthorized_client`.